`/privacy-legal:pia-generation` is the destination of two handoffs in the "plugin triangle" of Anthropic's claude-for-legal repository, the group made up of the AI governance, product counsel and privacy plugins. The first handoff happens when the privacy plugin detects that an AI use case involves personal data. The second happens when the AI governance plugin detects that an impact assessment raises data protection issues. Both apply only if the plugin is installed.